Advanced is the highest complexity rating used in the Zoom plugin's Team Chat samples reference, found in Anthropic's knowledge-work-plugins repository, and three of the 10 official Zoom samples carry it. zoom-erp-chatbot-sample is listed as best for enterprise integration. task-manager-sample is listed as a full CRUD (create, read, update, delete) application. zoom-teams-chat-snowflake-sample is listed for Snowflake data integration. All three are written in Node.js.